**Q: My export link redirects to the real storage location, and our bot protection sits in front of it. Will Claude follow through?**

It won't. With file transfers for Claude connectors (the experimental `io.modelcontextprotocol/files` extension), your storage has to answer directly at the URL in the target, the object in your MCP server's response that says where Claude sends or gets one file. A redirect fails the transfer, so put the final URL in the target.

The bot protection has to go from that URL as well. Don't place a sign-in page, a bot challenge, or a filter on `User-Agent` or source address in front of it. To control access, make the URL carry its own authorization, such as a short-lived signature. The same applies to upload and download targets.